**`claude --from-pr <number>`**

`claude --from-pr <number>` is a Claude Code CLI command that opens the session picker with a filter applied. The picker then shows the sessions linked to the pull request with that number. A session is a saved Claude Code conversation tied to a project directory, and the picker is where you select one to resume.

```bash
claude --from-pr <number>
```